**Design note: recording token usage from the beta Claude Messages API**

*Basis for the numbers.* Anthropic's API bills and rate-limits by token counts, and each response from `POST /v1/messages` reports them in `usage`. Our metering stores those reported counts and does not derive counts from visible text. The API transforms a request into a format suited to the model and parses the model's output before returning it, so `usage` does not line up one-to-one with what we send or receive. Even an empty string response has a non-zero `output_tokens`.

*Total input.* A request's input is split over three fields that must be added: `input_tokens`, `cache_creation_input_tokens` (tokens used to create the prompt cache entry) and `cache_read_input_tokens` (tokens read from the cache). The two cache fields can be null. In Python:

```python
def total_input(usage):
    return (
        usage["input_tokens"]
        + (usage["cache_creation_input_tokens"] or 0)
        + (usage["cache_read_input_tokens"] or 0)
    )
```

We also keep `cache_creation`, which breaks the cached tokens down by TTL (time to live).

*Retries after a refusal.* A refused request can come with a `fallback_credit_token`, a code that refunds the cache-miss cost of retrying on the fallback model. The result shows up in `usage.fallback_credit` on every response to a non-batch request that presented the token, in either redemption mode. Batch records will never have this object, since batch items accept and ignore the token.

*What we store.* We save `fallback_credit.status.type`. With `redeemed`, billing treats the conversation as having been on the retry model all along, even if the resulting shift is zero. With `not_applied`, there was no reprice, and we save `reason` alongside it.